A linked git worktree, created with Claude Code's `--worktree` flag or with `git worktree add`, changes how far Claude Code looks for project skills. In a session running there, the search through parent directories for `.claude/skills/` stops at the worktree root. On Claude Code v2.1.277 or later, a fallback applies: when the worktree checkout has no `.claude/skills` directory at its root, the main checkout's project skills load instead.